Visitors to a museum kiosk ask questions about exhibits, and a .NET service relays them to Claude. The developer wants to choose how long a request may wait, and has been racing each call against a hand-built timer.

The `Timeout` option of the Anthropic C# SDK replaces that timer. It takes a `TimeSpan` and can be set in two places. On the client, it covers the client's Claude API requests:

```csharp
using System;
using Anthropic;

AnthropicClient client = new() { Timeout = TimeSpan.FromSeconds(42) };
```

Through `WithOptions`, it covers a single call without affecting the original client:

```csharp
var message = await client
    .WithOptions(options =>
        options with { Timeout = TimeSpan.FromSeconds(42) }
    )
    .Messages.Create(parameters);
```

Here `parameters` is a `MessageCreateParams`. Timeouts are among the errors the SDK retries by default, so the kiosk's total wait can span several attempts.